**Shipped a Claude API cost change this morning. Can I compare tokens and dollars today, using the older usage and cost reports?**

Tokens yes, dollars not from those reports. A Console organization can make a same-day token comparison by reading `usage_report/messages` with hourly buckets for both the before and the after period. Today's dollar amounts don't appear in any legacy report. For those, use `/analytics/cost`, and wait until its `data_refreshed_at` value covers both periods you are comparing. Whichever route you take, read both sides from that same API with equal bucket widths and ranges that begin and end on bucket boundaries, and trust the result only if the traffic is attributable to your workload.